Settle events are the only events a Claude Managed Agents session accepts while it waits on the client (`stop_reason: requires_action`) or is paused at its budget (`budget_reached`). At the budget cap they are `user.tool_confirmation`, `user.tool_result`, `user.custom_tool_result` and `user.interrupt`. A `user.message` sent in either state returns a 400. With async tools the rule loosens: a session waiting on the client usually accepts a `user.message`.